**Conversation with the network team before an upgrade from 0.16.0**

An operator of self-hosted Claude Managed Agents on Kubernetes meets the engineer who runs the proxies. The deployment is on release 0.16.0; the same points hold for earlier releases.

**Engineer:** I see rules for `/cma-onprem/`. Do I rename them to `/cma-server/`?

**Operator:** Duplicate them. The new release calls `/cma-server/`, but old sandboxes and the console on our server still go to `/cma-onprem/`. We need matching rules for the two prefixes.

**Engineer:** The hostname your dispatcher uses redirects to the server's real address. Can that stay?

**Operator:** Not in the dispatcher's `ANTHROPIC_BASE_URL`. The dispatcher manages our sandboxes, and the new one doesn't follow redirects, so I have to give it the final address.

**Engineer:** I can switch its route this afternoon.

**Operator:** Wait until I've stopped it. If its proxy or that URL changes while it's running, it can delete sessions' files. The servers stay up, though.

**Engineer:** How do we know the new route works?

**Operator:** With the dispatcher still stopped, we read a session through the new proxy or address. A `200` lets us continue, and any other result means we hold.

**Engineer:** Anything outbound? We filter requests to the Claude API.

**Operator:** The filter has to let through the `anthropic-beta` header and the `thinking.block_binding` field. Otherwise model calls from the new release can fail.

**Engineer:** And if the filter can't be changed?

**Operator:** In that case I turn off earlier thinking instead.